Rafael, a platform administrator at a biotech company, wants to learn which of his organization's Claude connections are used each day, and whether a given one is used mostly by people chatting or by people coding.

In the Claude API's beta organization Analytics API, `BetaAnalyticsConnectorActivity` holds per-connector activity data for a given day. The unit is the connector, which matches the first half of his question. For the second half, separate objects give metrics by product for a single connector on a given day:

- `BetaAnalyticsConnectorChatMetrics` covers Claude.ai activity.
- `BetaAnalyticsConnectorClaudeCodeMetrics` covers Claude Code activity.
- `BetaAnalyticsConnectorCoworkMetrics` covers Cowork activity.

To compare chatting with coding, Rafael sets a connector's Claude.ai metrics beside its Claude Code metrics for the same day, and he adds the Cowork metrics as a third column.